A thinking block that accompanies a tool request has to go back to the Claude API intact when the client posts the tool results. Intact means three things here: the entire block is included, nothing in it is modified, and its signature is still attached. The signature is cryptographic, and the API relies on it to verify the block's authenticity. This requirement applies to any client that combines thinking with tool use.